**I assumed adding a reviewer model helps on any task. How would I tell whether mine is a good candidate?**

It's better to test the fit than to assume it. For the evaluator-optimizer workflow in the Claude Cookbook (December 2024), in which one LLM call generates a response and another evaluates it in a loop, there are two signs of a good fit:

1. The LLM's responses can be demonstrably improved when feedback is provided.
2. The LLM can provide meaningful feedback itself.

The first sign concerns the generating side: given a critique, the next answer is visibly better. The second concerns the evaluating side, because in this workflow the critique comes from an LLM call and not from a person. Look for both in your task.